**Our C# and PHP services can't take a raw dict for `permission_policy`. What SDK versions do we need for `auto` in Claude Managed Agents?**

C# needs 12.48.0 or later and PHP needs 0.48.0 or later. Each typed SDK has its own type for `auto`, the policy that lets the server evaluate every tool call:

| SDK | Version | Code |
|---|---|---|
| C# | 12.48.0+ | `PermissionPolicy = new BetaManagedAgentsAutoPolicy()` |
| PHP | 0.48.0+ | `permissionPolicy: BetaManagedAgentsAutoPolicy::with()` |
| Java | 2.63.0+ | `.permissionPolicy(BetaManagedAgentsAutoPolicy.builder().build())` |
| Go | 1.72.0+ | `OfAuto: &anthropic.BetaManagedAgentsAutoPolicyParam{}` |

In Go, the `OfAuto` arm belongs to the `PermissionPolicy` union. A service pinned to an older release has two options: upgrade the SDK, or build the request through cURL or `ant`.